# Organization webhook endpoints in the Claude API

A webhook endpoint is an HTTPS URL registered with Anthropic, together with a list of the event types that should be delivered to it. The Claude API offers an organization-level kind, the *organization webhook endpoint*. Its owner is the organization as a whole, and it is not attached to any one of the organization's workspaces.

## Creating one

The create operation is `POST /v1/organizations/webhooks`, whose full address is `https://api.anthropic.com/v1/organizations/webhooks`. The operation is in beta, so every request has to carry the header `anthropic-beta: webhooks-2026-10-07`. Anthropic turns the feature on for each organization, and organizations with HIPAA readiness enabled cannot use it.

## Event types

An endpoint subscribes to events through its `enabled_events` array, which needs at least one entry. Seven values are accepted, and their prefixes sort them into three groups:

| Prefix | Event types |
|---|---|
| `external_key` | `external_key.failed`, `external_key.recovered` |
| `external_storage` | `external_storage.failed`, `external_storage.recovered` |
| `user_profile` | `user_profile.enforcement_action_opened`, `user_profile.enforcement_action_resolved`, `user_profile.program_status_updated` |

Because the field is an array, a single endpoint can list one event type or several.

## The limit

An organization can hold no more than 32 organization webhook endpoints. The count covers enabled endpoints, which receive deliveries, and disabled endpoints, which do not. An organization with 20 enabled endpoints and 12 disabled ones has therefore reached the maximum, even though only 20 of its URLs are being sent anything.